**Retiring the sidecar that swaps tokens**

A comic-book translation service on EKS runs a shell sidecar that reads a mounted token every few minutes, trades it for Claude API access, and leaves the result for the Python app. The sidecar is one more thing to maintain.

The Anthropic Python SDK does this job itself through Workload Identity Federation (WIF). `IdentityTokenFile` wraps the path of the Kubernetes-projected token, here `/var/run/secrets/anthropic.com/token`, exposed as `ANTHROPIC_IDENTITY_TOKEN_FILE`. The SDK gets the identity token from that file and handles both exchange and refresh.

```python
import os

import anthropic
from anthropic import IdentityTokenFile, WorkloadIdentityCredentials

credentials = WorkloadIdentityCredentials(
    identity_token_provider=IdentityTokenFile(
        os.environ["ANTHROPIC_IDENTITY_TOKEN_FILE"]
    ),
    federation_rule_id=os.environ["ANTHROPIC_FEDERATION_RULE_ID"],
    organization_id=os.environ["ANTHROPIC_ORGANIZATION_ID"],
    service_account_id=os.environ["ANTHROPIC_SERVICE_ACCOUNT_ID"],
    workspace_id=os.environ.get("ANTHROPIC_WORKSPACE_ID"),
)
client = anthropic.Anthropic(credentials=credentials)
```

This projected-token path works only inside a pod, and the token must be projected with the audience `https://api.anthropic.com`.